A systems administrator at a hotel group doesn't want git on front-office computers, but she does have an artifact repository that every device can reach. She needs to get the group's plugins into Claude Desktop on 3P (third-party).

She can host the plugin marketplace, the `marketplace.json` catalog of Claude plugins, over HTTPS. It is served as static files from a web server, an artifact repository, or an object store, so devices don't need git. The fetch goes through the same proxy and TLS path as the rest of the app. One rule shapes the layout: the plugins' zip archives and `marketplace.json` must come from the same HTTPS origin, such as `https://plugins.acme.example.com`. Claude Desktop sends the marketplace credential, the credential configured for that marketplace, only to that origin.